**Q: Claude Code asks for my permission before it calls the dice tool on my MCP server. Can I approve that tool up front?**

Yes, name it in `--allowedTools`. The flag lets Claude call the named tool without stopping to ask you. MCP tools in Claude Code are named `mcp__<server>__<tool>`, so for `roll_dice` on a server registered as `quickstart`, a single-prompt run with `claude -p` looks like this:

```bash
claude -p "Roll three 20-sided dice using the quickstart server and tell me each roll and the total." \
  --allowedTools "mcp__quickstart__roll_dice"
```

The question you're seeing is expected behavior. In an interactive `claude` session started without `--allowedTools`, Claude Code asks for permission before it calls `roll_dice`.